**I'd like our CI job to fail early if the Claude model we configured can't handle what the app needs. Is there a programmatic way to ask what a model can do?**

There is: the Models API on Claude Platform lets code query a model's limits and capabilities. Your CI step can look up the configured model, such as Claude Sonnet 5.6 (`claude-sonnet-5-6`), and compare the result with the app's requirements before deployment. That spares you from maintaining a hand-copied table of model specifications next to the build scripts. The API reference, which shows how to make the query, is at https://platform.claude.com/docs/en/api/models/list.